A video edit begun in one Claude chat can be continued in another when the project is stored with an account. One AI video editor in the Claude marketplace works this way, and it exports a 4K MP4 once the user is done. That editor is Cardboard, whose listing says projects are saved to the user's Cardboard account and can be picked up in any chat.